**Memo to finance: forecasting the nightly report job**

Our nightly job sends data files to Claude through the Messages Batches API and offers the code execution tool, which lets Claude run code in a sandboxed container. The requests include neither `web_search_20260209` nor `web_fetch_20260209` (nor later versions), so code execution is billed by execution time on top of tokens. Three points shape the forecast.

**Batching does not change the tool's price.** The Messages Batches API accepts the code execution tool, and a code execution call made in a batch is priced the same as one in a regular Messages API request. The forecast should carry no batch adjustment on this line.

**The rate and the allowance.** Our organization gets 1,550 free hours every month. Usage past that point costs $0.05 USD per hour, per container. Execution time also has a 5-minute minimum, so an estimate built from a script's raw runtime of a few seconds will be too low.

| Billed container hours in a month | Hours over 1,550 | Charge |
| --- | --- | --- |
| 1,200 | 0 | $0.00 |
| 2,000 | 450 | $22.50 |
| 3,550 | 2,000 | $100.00 |

The allowance belongs to the organization, so other teams' time-billed code execution draws on the same 1,550 hours.

**Attached files count even when no code runs.** Files in a request are preloaded onto the container. For that reason execution time is billed on a request with files whether or not Claude ever calls the tool. The forecast should count every nightly request that includes a file, not only those in which Claude ran a command.